**Field guide: which part of a Claude API response answers which refusal question**

When Claude declines a request, the Claude API returns a refusal, and a handful of fields describe it.

| Question | Field | How to read it |
|---|---|---|
| Was the request declined? | `stop_reason` | The value is `refusal`. Check it first, because the HTTP status is 200 and no error is raised. |
| Is there any text? | `content` | The array is empty if the refusal came before any output. |
| What kind of refusal is it? | `category` and `explanation` | Both are `null` when no named category fits. A retry leaves them `null`. |
| Which model refused? | `model` | If fallback to other models was set up and all of them declined, this names the last one. |
| Did the fallback model fail to run? | `stop_details.recommended_model` | It names a model when the fallback model was rate limited or overloaded. |

Since `category` and `explanation` can be `null`, they make poor branch conditions. Branch on `stop_reason` and supply the application's own message.

Every model declining is the most frequent reason for a refusal to survive fallback. An absent recommendation proves little, because rate limiting and overload are only two of the cases in which no fallback runs.

For debugging, store `stop_details.category` next to `model` for every refusal. The pair reveals which prompts and which models produce refusals. The category field's spelling depends on the SDK language:

- Java and PHP: `stopDetails.category`
- C# and Go: `StopDetails.Category`

With API tracing, the span for a request also holds the refusal category and the model that served it.